# How to test a custom SessionStore adapter in the Claude Agent SDK

A `SessionStore` is an adapter that mirrors Claude Agent SDK session transcripts to your own backend through two required methods, `append` and `load`, and four optional ones. The TypeScript and Python SDKs both include a conformance suite that checks an adapter against the behavioral contract those methods must satisfy. You don't have to implement the optional methods to use it, because the tests for any optional method you left out skip automatically.

## TypeScript

The TypeScript suite requires Agent SDK v0.3.345 or later. Import it in a test file and call it with two arguments: a function that returns an empty store, and an object that holds your test runner's `test` function.

```typescript
import { runSessionStoreConformance } from "@anthropic-ai/claude-agent-sdk/testing";
// MyStore is your adapter; `test` comes from your test runner.

runSessionStoreConformance(() => new MyStore(), { test });
```

## Python

To run the Python suite with pytest, install it first:

```bash
pip install pytest
```

Then write an async test that hands your adapter, here `MyRedisStore`, to the suite:

```python
import pytest
from claude_agent_sdk.testing import run_session_store_conformance


@pytest.mark.anyio
async def test_my_store_conformance():
    await run_session_store_conformance(MyRedisStore)
```

The argument is a zero-argument factory, and the suite calls it once per contract to get a fresh store. A class serves as that factory only when its constructor takes no arguments. If your adapter expects a pre-configured client, pass a lambda that builds the store.

Whichever form you pass, every store that the Python factory returns has to begin with empty storage, since the contracts reuse the same session keys. Have the lambda set up isolated backing storage on each call: a fresh in-memory fake, a unique key prefix, or a new test database.